**`hook_execution_complete` OpenTelemetry event in Claude Code 2.1.280**

`hook_execution_complete` is a Claude Code OpenTelemetry event about hook execution. On September 22, 2026, version 2.1.280 added two pieces of information to it: hook output sizes, and the number of oversized outputs that were saved to a file. A second hook-related improvement shipped in that version. The timeout notice for UserPromptSubmit hooks, along with the debug log, began naming which hook command timed out.